`cache_control={"type": "ephemeral"}`, set at the top level, asks for prompt caching on each turn of a message thread, the beta Claude Messages API feature that holds a conversation on the server. The field is optional. Leaving it off does not change what is uploaded, since later turns send only new messages either way, but then nothing is cached unless you place cache breakpoints yourself. With the Python SDK thread helper:

```python
thread = client.beta.messages.thread(
    model="claude-opus-5-6",
    max_tokens=1024,
    cache_control={"type": "ephemeral"},
    system="You are a support agent for Acme. Keep replies short.",
)
```